**Q: If I restart my notebook, do I lose the schema embeddings from the Claude text-to-SQL example?**

They survive a restart, because they are written to disk. The Python `VectorDB` class in the Claude Cookbook guide "Text to SQL with Claude" (September 23, 2024) uses pickle to save three things to `./data/vector_db.pkl` by default: the embeddings, the metadata, and the cache of query embeddings, which is serialized as JSON first.

```python
def save_db(self):
    with open(self.db_path, "wb") as file:
        pickle.dump(
            {
                "embeddings": self.embeddings,
                "metadata": self.metadata,
                "query_cache": json.dumps(self.query_cache),
            },
            file,
        )
```

When you create a `VectorDB`, it loads that file if it exists. Otherwise it starts with empty embeddings, metadata and cache. The `db_path` constructor argument sets the file location.